**Testing ideas and hearing other viewpoints**

Sometimes a person has an idea and wants a reaction to it, needs perspectives other than their own, would like a recommendation, or simply wants to talk something over. These are the purposes served when Anthropic's Claude acts as a debate or brainstorming partner, a role that it is great at.